**`client.Beta.Sessions.Threads.Events.StreamEvents` in the Anthropic Go SDK**

`client.Beta.Sessions.Threads.Events.StreamEvents` streams the events of a session thread. The beta method takes a context, a `threadID` and an `anthropic.BetaSessionThreadEventStreamParams` value. Its endpoint is GET /v1/sessions/{session_id}/threads/{thread_id}/stream, which ends in /stream and not /events/stream. It returns exactly one value, a `*ssestream.Stream[anthropic.BetaManagedAgentsStreamSessionThreadEventsUnion]`, so the call site assigns a single variable and has no `err` to receive.

```go
// params is an anthropic.BetaSessionThreadEventStreamParams value
stream := client.Beta.Sessions.Threads.Events.StreamEvents(ctx, threadID, params)
```